`response.arrayBuffer()` supplies the second of two awaited steps in a Files API download with the Claude API TypeScript SDK. Step one, `client.files.download` with a file ID, resolves to a response object. Step two reads the content out of that object. The bytes are available only after both have been awaited.

```typescript
const response = await client.files.download("file_011CNha8iCJcU1wXNR6q4V8w");
const bytes = await response.arrayBuffer();
```

Use SDK 0.119.0 or later and call `client.files` with no beta header.